**Decision Guide: Is the Informatica Plugin for Claude a Fit?**

The Informatica plugin appears in the Claude marketplace as a tool for governed catalog discovery on Informatica Intelligent Data Management Cloud, which its listing also labels CDGC. Three questions help a team decide whether it applies.

**Does the organization meet the requirements?** The plugin needs an Informatica IDMC tenant, where IDMC stands for Intelligent Data Management Cloud. It also needs the Informatica Catalog Discovery connector. A team missing either one does not satisfy what the listing says is required.

**Is the thing being sought one that the plugin can find?** According to the listing, the plugin locates tables, columns, files, glossary terms and policies throughout the enterprise catalog. A question about where a particular column lives, or which policy exists for a kind of data, falls within that range.

**Does the task match one of the listed uses?** The listing names four:

- Finding governed data, for when the right table or file is not yet known.
- Checking sensitivity before querying, for when a column is known but its classification is not.
- Looking up glossary terms, for when a business term needs its agreed meaning.
- Getting safe-usage guidance, for when a project needs suitable datasets and the restrictions on using them.

A team that has the tenant and the connector, and whose question fits one of these uses, is working within what the Informatica plugin's listing describes.